Projects is a Claude feature that organizes conversations by topic, client or workflow. A Project maintains context across the conversations in it, and it can be shared with team members. In a Claude Enterprise deployment, Projects is among the key enterprise features that users should understand, and it is one of the core features covered in introductory all-staff training alongside Artifacts.